**Q: I'm new to Claude plugins and was looking at Omitly for working with PDFs. My understanding is that the files stay on my own machine and don't get uploaded somewhere. Have I got that right?**

Yes, that matches what Omitly's listing in the Claude marketplace says. The listing calls the plugin "on-device PDF tools for Claude", and it marks the Omitly component with the label "Runs on your computer". On the question of where files go, the listing states: "Your PDFs never leave your machine."

The description of the plugin's `/check` command repeats the point, noting that the check is on-device and that the PDF never leaves the user's machine. These statements are the listing's own claims about how Omitly works.